**Q: What kind of request is exam-forecast in the law-student plugin meant for?**

The exam-forecast skill, part of the law-student plugin in Anthropic's claude-for-legal repository, lists its triggers in its description. It is meant to be used when the user says "what's on the exam", "analyze past exams" or "predict the exam", or when the user shares past exams. The direct invocation is `/law-student:exam-forecast`. Although "predict the exam" is one of the trigger phrases, the skill does not claim to predict anything. It analyzes a professor's past exams for recurring patterns and produces a forecast of likely emphases, which a student uses to weight review time.